**Q: For a display-only MCP app widget, my understanding is that the tool should return some readable text as well as the chart data. Is that right?**

Yes. The widget-templates reference in the `build-mcp-app` skill (mcp-server-dev plugin, anthropics/claude-plugins-official) says the tool behind a display-only widget, meaning one such as a chart or preview that only renders, should return a text summary alongside the widget. Its stated reason is that Claude can keep reasoning while the user sees the visual. The `show_chart` example puts a sentence about the revenue change ahead of the data points:

```typescript
return {
  content: [{
    type: "text",
    text: `Revenue is up ${data.change}% over the ${range}. Chart rendered.\n\n` +
          JSON.stringify(data.points),
  }],
};
```